**Webhooks and HIPAA?**

*The payloads hold only an event type and IDs, not the full object. Does that put webhooks in a different HIPAA category from the rest of Managed Agents?*

No. Claude Managed Agents, which is in beta, is not eligible for HIPAA, and that status extends to every Managed Agents sub-feature. Webhooks are one of those sub-features, so the small payload doesn't earn them separate treatment. Don't carry over the exception from the neighboring topic, either: for zero data retention (ZDR), self-hosted Managed Agents under Legacy ZDR are excepted from ineligibility, but the HIPAA status comes with no such exception.